**Lumin: agreements and e-signatures from a Claude chat**

Lumin is a plugin listed on the Claude marketplace at claude.com/marketplace/plugins/lumin. Its listing describes it in one line: "Contracts, templates, e-signatures and PDFs, all handled in Lumin from your Claude chat." A user who connects Lumin to Claude can create agreements, send them for signature and track them through to completion.

The capabilities on the listing follow the life of an agreement. At the start, Claude can draft a contract, or it can generate a document from one of the user's Lumin templates. It can then send a signature request, which asks people to sign the document. A request can carry a signing order, meaning the sequence in which the signers sign, and a due date.

After a request has gone out, the work turns to tracking. Claude can check who has signed and who has not, and it can send reminders to signers. Once the signatures are in, Claude can download signed copies together with their Certificate of Completion.

The listing names four purposes for the plugin. It says that Lumin is useful for getting contracts signed faster, for keeping track of agreements that are still waiting on signatures, for reusing standard templates without starting from scratch, and for keeping signed records organized. These benefits are the listing's own claims about the plugin.